**Our gateway catches the Claude API's prefix check 400 and recovers automatically. The caller gets a good response. Do we need to tell them anything?**

Yes, report that you recovered. The prefix check on Claude models with preserved thinking fails when something earlier in the conversation, such as the system prompt, tools, or a message, has changed and made later thinking invalid. Your recovery got the caller a response, but their history still holds the change. They also might not be able to see rewrites made in your layer. Recovering on someone's behalf is an option for a library, proxy, or gateway, provided that it says so and doesn't conceal that the error happened.